Marisol runs IT operations for a logistics company. Her team already works in a set of security tools every day, and her director asks whether Claude can be connected to them.

Anthropic addressed this in a Claude changelog entry titled "Introducing integrations with 28 security and compliance tools." It announced 28 integrations that connect Claude to the security and compliance tools that a team already runs. All of them are built on the Claude Compliance API, which gives programmatic access to conversation content and activity events.

Her answer to the director needs one qualification. At the time of the announcement, some of the 28 integrations were in preview or coming soon. Marisol therefore reports that Anthropic announced 28 integrations, and adds that she still has to confirm whether the one for each of her tools exists and what its status is.